Reusing one options object everywhere can create an infinite loop in the Claude Agent SDK. Suppose a hook callback starts a nested query and passes along options in which that very callback is registered. The nested query triggers the callback, which starts another query, and the chain may never end. The fix is to leave the hook out of the options handed to the nested `query()` call. This applies to hooks on the `UserPromptSubmit` event.